The agent in Claude Managed Agents (beta) is the resource that defines how Claude behaves within a session, including the model, the system prompt, the tools and the MCP servers. It is created separately from the session. A session create request points to it through the `agent` parameter in one of three forms:

- an agent ID string, which uses the latest agent version
- a pinned-version object with `type: "agent"`
- an overrides object with `type: "agent_with_overrides"`, which changes parts of the configuration for that session